**Pause when the prompts reach the terms**

Clicking straight through every prompt is the wrong way for an approved Claude Platform company to work in the Verification Portal. The terms are a stopping point, and the decision about them belongs before setup begins. A company that wants the beta Enterprise Frontier Safeguards feature accepts them. A company that only wants its eligible internal use organizations to call supported Covered Models (models that require data retention) under the Legacy zero data retention that they already have can finish without them. That second route delivers the data retention exemption alone.